**`capabilities.thinking.types`**

In the Claude API's beta Models API, `capabilities.thinking.types` reports which of four thinking types a model accepts. With `adaptive`, the model decides whether and how much to think. `enabled` is extended thinking with a `budget_tokens` value set by the caller. `disabled` turns thinking off. `between_tools` also turns thinking off, and any short progress updates the model writes between tool calls come back as thinking blocks.

```json
{
  "thinking": {
    "supported": true,
    "types": {
      "adaptive": { "supported": true },
      "between_tools": { "supported": true },
      "disabled": { "supported": true },
      "enabled": { "supported": true }
    }
  }
}
```